Absent and `null` mean different things in a Claude Managed Agents session create request. Code that builds the request body and fills unused options with `null` gets a 400 error if it does so for the field that controls async tools, the feature that lets an agent work while tool calls run. Code that drops the field altogether gets the same outcome as `{"type": "disabled"}`. To leave the feature off, omit `async_tools` rather than sending it as `null`.